Routing `handoff_request` events from one agent to another through a user's own orchestration layer is demonstrated by a reference event loop, `scripts/orchestrate.py`. The templates for deploying those agents as Claude Managed Agents point to the system prompt and skills that the matching plugin uses, and come with `agent.yaml`, leaf-worker subagents, steering-event examples and security notes per agent. They are kept, one directory for each agent, in `managed-agent-cookbooks/` of Claude for Financial Services (`anthropics/financial-services`).